A screenwriting assistant lets writers change models from a dropdown in the middle of a session. One writer plots an act with Claude Fable 5.1, switches to the older Claude Fable 5 for dialogue, and the developer wants to know whether the earlier reasoning traveled along with the history.

It didn't. As of September 1, 2026, a thinking block (the model's reasoning in a response) from Claude Fable 5.1 or Claude Mythos 5.1 was preserved across turns only for the model that produced it or a newer one. The API dropped such a block when it was replayed to an earlier model.

To see this happen, send the `thinking-binding-controls-2026-08-01` beta header. It reports dropped blocks in the `input_transformations` response field, so the app can log the loss or tell the writer that switching to an earlier model leaves that reasoning behind.